When end customers get zero data retention (ZDR) from your company, two jobs precede your first cloud account link with Anthropic. One is a conversation with your Anthropic account team. The other is working out how you'll separate eligible traffic, and it applies before you link anything at all. Only after both should linking in the Verification Portal begin, and since you can't unlink a linked cloud account yourself, the sequence deserves care.